**How can I size up our system prompt and reference files in tokens for a Claude API cost estimate?**

Run them through the Claude API's `count_tokens`. It returns the token count for prompts and files without running inference, so the model generates nothing and you still get the number your estimate needs. Multiply the counts by per-model rates taken from Anthropic's current Pricing page, since remembered prices aren't reliable. Keep in mind that counting one prompt gives a single-turn picture. If you know your monthly bill, compare the estimated baseline with it; a gap usually means that multi-turn conversation history grew in a way the estimate missed.